# Questions and answers: the three tabs of the Claude for Government Account portal

The Account portal is the part of the Claude for Government web portal that shows a user their own information. It has three tabs named **Account**, **Usage**, and **Sessions**.

**My access has paused. Where can I check whether I reached a limit?**
Open **Usage**. When a limit fills, access pauses until that limit resets. The tab shows how much of your personal allowance is spent and when the next reset happens.

**Who can answer questions about my allowance?**
Your organization's owner handles questions about your allowance and about your access. Your IT help desk is the contact for the app.

**How do I find my role or seat tier before I ask?**
Both appear on the **Account** tab, which sets out who you are and what access you have. The tab also lists your name, email address, and organization.

**Can I see everywhere that I am signed in?**
Yes. The **Sessions** tab lists each browser and each Claude application where you are signed in at the moment.

**Can I close one of those without going to that device?**
You can sign out any of them remotely. Select **Sign out** on the row for the browser or application that you want to end.

**Claude Desktop is misbehaving, but my allowance looks fine. Is that for the owner too?**
No. A problem with the app belongs with your IT help desk.